# Briefing: keyless direct Foundry access from the Claude Office add-in

**What it is.** The claude-for-msft-365-install plugin (anthropics/financial-services) supports a keyless path in which the Claude Office add-in calls a Foundry resource directly with the user's Entra token. The manifest combines `gateway_auth_source=entra` with `azure_resource_name`, and it sets:

```
entra_scope=https://cognitiveservices.azure.com/.default
```

**What the Entra app needs.** The customer's app registration takes one delegated permission, `user_impersonation`, found under API permissions → Azure Cognitive Services, followed by admin consent for the tenant. The Expose an API step and the `accessTokenAcceptedVersion` setting both stay out of this path, because the token is audienced to Azure and not to the customer's own app.

**Who validates the token.** The customer runs no backend here. Azure checks the signature and the audience, where `aud` is `https://cognitiveservices.azure.com` and `scp` (the scope claim) is `user_impersonation`. It then authorizes the call according to the user's role on the resource.

**Which role.** Every user must hold Cognitive Services User on the Foundry resource, granted in the Azure Portal under the resource's Access control (IAM). This is the data-plane role for direct model inference. Two similarly named roles are the wrong choice. Cognitive Services OpenAI User covers OpenAI models only. Foundry User / Azure AI User is the renamed role for the Foundry agent and project plane, which is a different data plane.

**What `user_impersonation` means.** The permission is delegated, and it serves the add-in's per-user interactive sign-in. It is not a server-side on-behalf-of exchange, which Azure AI resources do not support.